**Worked scenario: checking the first run of a multiagent Claude Managed Agents setup**

An engineer has just run a multiagent session that researches a topic across several threads and writes a summary file. It took longer than expected. He inspects it in the Console session viewer, available to Developers and Admins, in three passes.

**Pass one: the threads.** The timeline minimap gives each thread a lane of its own, and he counts the lanes to confirm that the work was split. He presses `d` to bring up the Inspector side panel and selects Threads, which lists status and context size for each thread. One thread has a much larger context than the others. He switches to it, and the context-size chart, which follows the current thread, shows where it grew.

**Pass two: the tools.** The Tools tab reports call counts, failures and median duration for every configured tool. A search tool shows several failures, so he jumps straight to one of those calls. To read exactly what was recorded, he opens the Events tab, where raw events appear in server order with JSON for each. The Deltas view there has nothing for this run, because it covers messages that streamed while the page was open and he arrived afterwards.

**Pass three: inputs and outputs.** The Resources tab shows what the session had and what it left behind: mounted files, repos, skills under `/workspace/skills`, files in `/mnt/session/outputs`, and memory stores with per-session memory changes. The summary is present under `/mnt/session/outputs`, and the memory store shows the changes from this session.

His follow-up list has two entries: the failing search calls and the oversized thread.